**Managing an organization's API keys from Go**

A Go program that needs to look up, modify or enumerate the API keys of an Anthropic organization can do so with the Anthropic Go SDK, anthropic-sdk-go. The calls sit under the client's `Beta` namespace, inside `Organization`, in a service named `APIKeys`. The full selector is `client.Beta.Organization.APIKeys`, and its three listed methods match those three jobs: `Get`, `Update` and `List`. In the example, `query` is an `anthropic.BetaOrganizationAPIKeyListParams` and `body` is an `anthropic.BetaOrganizationAPIKeyUpdateParams`.

```go
page, err := client.Beta.Organization.APIKeys.List(ctx, query)
key, err := client.Beta.Organization.APIKeys.Get(ctx, apiKeyID)
updated, err := client.Beta.Organization.APIKeys.Update(ctx, apiKeyID, body)
```